Before a monthly budget meeting, Aiko has to show which skincare items earned back their advertising money. The brand advertises on Google, Microsoft and Meta, and she wants one comparison by item.

In the Windsor.ai for Shopping Feeds plugin for Claude, the command for this report is:

```
/product-performance
```

It reports spend, clicks, conversion value and ROAS (return on ad spend) per product for the last 30 days. The report spans Google Ads Shopping and Performance Max, Microsoft Ads Shopping and Meta Ads catalog ads, and it includes free listing clicks as well.

Aiko can label her slide with the 30-day window and set each product's spend beside its conversion value. The free listing clicks appear alongside the paid figures, so she can point out items that draw clicks outside the ads.